**Q: I've always assumed a signal is a signal, whenever it happened. Does Common Room's guide weigh old and new activity equally?**

It doesn't. The first interpretation principle in the signals guide of the Common Room plugin's account-research skill is "Recency matters most." The guide's own comparison is that a signal from yesterday far outweighs one from 6 months ago. It draws a practical rule from this: always note timestamps. Take a login frequency drop as an example. Under this principle, one seen yesterday should carry far more weight in account research than the same drop seen half a year back, and recording the date is what lets a reader tell the two apart.